**Q: Can't find a user's Connection ID in the Claude Console, so I can't unlink them there. Can the user do it on their side? Where?**

They can do it on claude.ai. Ask them to open **Settings > Account** and look under **External apps you signed in to with Claude**, which is where users unlink an app that uses Sign in with Claude (beta). The ID may be missing because the Console's **User events** tab only shows sign-ins from the last 28 days.

Warn them that an unlink can't be undone. To link again, they have to sign in and approve offline access (which lets your app keep its access), and that makes a new connection. Anthropic won't notify your app when the connection ends.